# Who decides how much Claude thinks

In the Claude API, either Claude or the developer can determine the amount of thinking. Leaving the timing and amount to Claude is done with `{"type": "adaptive"}`. Setting a budget by hand is manual extended thinking, `{"type": "enabled"}`, where `budget_tokens` cannot go below 1,024. Either object is passed as the `thinking` parameter. Tokens spent on thinking are charged against `max_tokens`. Models differ in the types they accept and in their behavior when the parameter is absent, so both points need checking per model.

```json
{"thinking": {"type": "enabled", "budget_tokens": 2048}}
```